**Q: What's the call to take a single workspace off a telemetry destination?**

Use the beta Remove a Telemetry Destination Workspace endpoint of the Claude API:

```
DELETE /v1/organizations/telemetry_destinations/{destination_id}/workspaces/{workspace_id}
```

Each request takes one workspace out of the destination's workspace list. The destination is named by its `tdst_...` ID and the workspace by its `wrkspc_...` ID, both in the URL path.

Check what kind of list the destination has before you send it. With an `include` list, the removed workspace's spans stop going to the destination. With an `exclude` list, they start going there. A destination with `workspaces.type` set to `all` has no list, and the request fails with 400.